# How to store a JWT bearer private key for the self-hosted Agent Proxy

With Claude Code's self-hosted Agent Proxy, an OAuth 2.0 JWT bearer private key can stay on the proxy's machine while claude.ai holds only a secret reference, `secret:<id>`, naming an entry in the proxy's secrets file.

**1. Confirm the key type.** JWT bearer takes an unencrypted RSA key of 2048 to 4096 bits in PKCS #1 or PKCS #8 form. EC keys on P-256, P-384 or P-521, in SEC 1 or PKCS #8 form, are accepted for OAuth 2.0 client credentials.

**2. Encode the PEM text as base64 with no line breaks.** Do it yourself, in your own terminal:

```bash
base64 -w0 jwt-key.pem > jwt-key   # Linux
base64 -i jwt-key.pem > jwt-key    # macOS
```

Never put the value on a command line or in chat, and don't paste it. A terminal cuts a typed or pasted line at 4,095 characters on Linux and at 1,024 on macOS, so move base64 key text from a file or through a pipe on standard input.

**3. Add the entry.** `allowed_hosts` is the list of hosts the secret may go to. For any private key it needs the token URL's host and every host the credential is used for. Leaving out either one makes the proxy refuse the request.

```yaml
jwt-key:
  material: file:/etc/agent-proxy/secrets/jwt-key
  allowed_hosts: [auth.example.com, api.example.com]
```

Restart the proxy after changing the secrets file.

**4. Check the stored file without printing it.** As the proxy's account, run:

```bash
base64 -d /etc/agent-proxy/secrets/jwt-key | openssl pkey -noout -passin pass:
```

For values that aren't private keys, check the size instead.